In a self-hosted environment, reaching the repository's monthly spend limit makes Claude Code's PR Steward stop watching a GitHub pull request. Getting it back takes two steps: the limit is raised by an Owner or the first of the month (UTC) arrives, and then you restart PR Steward in the way its comment describes. That comment opens with `Claude PR Steward: I've stopped watching this pull request because this repository has reached its monthly spend limit`.